**A teammate wrote our Claude API handler on the assumption that reasoning always arrives in one single block format. Is that safe?**

No. A Claude API response can hold two kinds of reasoning block: the thinking block and the redacted thinking block. Both belong to thinking, the feature in which Claude reasons through a problem before answering. A handler written for only the first kind overlooks the second, so plan for both wherever your code reads the response.

Avoid estimating cost from the reasoning text that you can read. The tokens that Claude uses to think are billed as output tokens whether or not the response shows them. `usage.output_tokens` is the billed number, and `usage.output_tokens_details.thinking_tokens` is the part of it that went to thinking.